On his laptop, Dmitri has a folder of Appium test scripts and a fresh Android build of a warehouse scanning app. He needs to know whether the build works on real hardware. The run-automation-suite skill in the Kobiton Testing plugin for Claude runs local Appium test scripts against Kobiton devices. It guides the user through four stages: app upload, device selection, capability parsing and local execution. The skill's description says it is meant for when a user asks to run mobile tests or validate an APK, the Android app package, which matches Dmitri's request. He can ask Claude to validate his APK, and the skill takes him through uploading the app, picking a device, parsing capabilities and executing his scripts locally.